**What shape does an Anthropic SDK middleware have, and what is this "next handler" argument it receives?**

You can write a middleware as a function. Among its parameters are the request about to be sent and the next handler, which is whatever follows this middleware in the chain. Usually that is another middleware. The last middleware has none after it, so its next handler is the one that sends the request using the HTTP client.

In the Python SDK the next handler is the `call_next` parameter:

```python
from typing import Any

from anthropic import APIRequest, APIResponse, CallNext


def passthrough(request: APIRequest, call_next: CallNext) -> APIResponse[Any]:
    return call_next(request)
```

This function is written identically wherever it sits in the chain, whether `call_next` leads to another middleware or to the HTTP send.